Two admins adding OpenTelemetry destinations in the Claude Console, so that the Claude API sends spans to their observability platforms, may see different forms. One uses a platform that the Console lists and is asked for platform-specific details, an API key for example. Those details replace **OTLP endpoint URL**, **Request headers**, and **Traces endpoint URL**. The other uses an unlisted platform and chooses **Custom**. Either admin can skip **Name**, which is optional. The difference comes from their selection in the **Provider** field.